The `oncall-setup` skill in Anthropic's oncall-kit repository sets out what happens when the Phase 3 replay of held-out incidents fails its gate. Claude applies the proposed playbook diffs with human review and re-runs the replay with fresh holdouts. The skill's instruction is "Never lower the bar." A team with thin history that exhausts its holdouts goes to shadow with the alert-watch routine in review-only mode, rather than re-testing on incidents the playbooks have now seen.